Before automating changes to Claude's GitHub access, Lukas has one worry. His script reads the current lists, edits them and writes them back, and he wonders whether access that the read never showed him would be wiped by the write.

With Update Bundle Repositories, in the beta Claude Tag API, it normally is not. The endpoint, `POST /v1/organizations/claude_tag/bundles/{bundle_id}/repositories`, replaces the repositories that a Bundle grants Claude write or read-only access to, and access that a read does not return is left as it is.

There is one exception. Adding an entry of the form `owner/*` removes access to a repository that Claude's GitHub App no longer reaches in that GitHub organization. If Lukas adds `acme-labs/*` to `repositories`, and the App no longer reaches one repository in `acme-labs`, the access to that repository is removed.